**The `.jsonl` format of Message Batch results**

`.jsonl` is the format in which the Claude Message Batches API delivers results. Each line is a valid JSON object that represents the result of a single request in the Message Batch. The object holds the request's `custom_id` and a `result` with a `type`. Batch results use the API version of the request that created the batch. A successful line has this shape, with the message body abbreviated:

```
{"custom_id":"my-first-request","result":{"type":"succeeded","message":{...}}}
```